**Questions and answers: Gmail and the contract-review skill**

*Where are the Gmail instructions for contract review written down?*
They are in gmail-fetch.md, a reference file of the contract-review skill in Anthropic's Small Business plugin. Its path in the GitHub repository anthropics/knowledge-work-plugins is `small-business/skills/contract-review/reference/gmail-fetch.md`.

*What does that file ask Claude to do?*
It tells Claude to use the Gmail MCP connector, the link between Claude and the user's Gmail, to find contract attachments in recent email.

*Is Claude meant to look through the rest of the inbox?*
No. One of the file's two prohibitions reads: "Do not read emails unrelated to the contract (no general inbox trawl)."

*Can Claude answer the person who sent the contract, or prepare a draft for later?*
The instructions rule out both while the review is under way. The second prohibition reads: "Do not send any reply or draft email during the review workflow."

*What happens when the user has not connected Gmail?*
The file provides a fallback in which Claude says that it found no recent contract attachment and asks for the document by another route. The wording is: "I didn't find a recent contract attachment in Gmail — can you forward it or attach the file directly?"

*And when Gmail is connected but the search finds no matching attachment?*
Claude is told to use that same message. The user can then forward the contract or attach the file directly.